"Use a different name on invoices" is a checkbox in the billing settings of the Claude Team plan. Checking it lets invoices show a name other than the one tied to the payment method. An organization Owner finds the box while adding or updating the payment method in Organization settings > Billing, and checks it at that point.